**Can I keep `web_search_20260209` and still use Zero Data Retention?**

Our Claude API setup uses Zero Data Retention (ZDR). I assumed that means we're stuck on the old web search version forever. True?

**Answer:** No. A `_20260209` or later web search or web fetch tool can be used with ZDR once you disable dynamic filtering, the feature that filters results through internal code execution. Set `allowed_callers` to `["direct"]` on the tool object:

```json
{
  "type": "web_search_20260209",
  "name": "web_search",
  "allowed_callers": ["direct"]
}
```

With this setting, Claude can only call the tool directly, and the internal code execution step is bypassed. You give up dynamic filtering in exchange.